`This model does not support assistant message prefill. The conversation must end with a user message.` is the 400 error that Claude Sonnet 5.6 returns when the last turn of a Messages API request is an assistant turn that you filled in yourself, a technique called prefill. It is a breaking change for prefill code migrating from Claude Sonnet 4.5, Claude Sonnet 4 or Claude Haiku 4.5. Remove the prefilled turn so that the final entry in `messages` comes from the user.